After a Zoom Meeting SDK Linux recording bot has written separate raw video and audio files, they still have to be combined into one MP4. The audio input is declared as mono 16-bit little-endian PCM sampled at 32,000 Hz, the video input as 1280x720 YUV420 raw video, and the result uses libx264 for video and AAC for audio. The Zoom plugin's Meeting SDK Linux guide runs this merge from C++ by calling FFmpeg:

```cpp
system("ffmpeg -video_size 1280x720 -pixel_format yuv420p -f rawvideo -i video.yuv "
       "-f s16le -ar 32000 -ac 1 -i audio.pcm "
       "-c:v libx264 -c:a aac -shortest output.mp4");
```